**Worked example: following one message through a Claude Code webhook channel**

This trace uses `webhook.ts`, a TypeScript channel server that runs on Bun and listens on port 8788. A channel is an MCP server that pushes events into a Claude Code session. The feature is in research preview, and Team and Enterprise organizations have to enable it explicitly.

Start the session, then press `Shift+Tab` until the status bar shows `⏸ manual mode on`. In auto mode the classifier would decide the tool call, and no dialog would open.

```bash
claude --dangerously-load-development-channels server:webhook
```

A second terminal watches outbound traffic. `GET /events` keeps an SSE stream open, so messages show up live:

```bash
curl -N localhost:8788/events
```

A third terminal sends input. `POST` is the inbound side, and it accepts only requests whose `X-Sender` header is on the allowlist, here `dev`:

```bash
curl -d "list the files in this directory" -H "X-Sender: dev" localhost:8788
```

1. The body is not a verdict, so the server forwards it to Claude as a channel event.
2. Claude's call to the `reply` tool opens a permission dialog. Claude Code, not Claude, then triggers the permission request notification handler, which passes the prompt and its five-letter ID to `send()`.
3. You approve with `curl -d "yes <id>" -H "X-Sender: dev" localhost:8788`. This body travels to Claude Code as a verdict notification, and Claude never sees it. A `no <id>` body takes the same route.
4. The `reply` tool handler now runs, and it too calls `send()`.

Both the prompt and the answer appear in the second terminal because the two handlers share one broadcaster:

```ts
const listeners = new Set<(chunk: string) => void>()
function send(text: string) {
  const chunk = text.split('\n').map(l => `data: ${l}\n`).join('') + '\n'
  for (const emit of listeners) emit(chunk)
}
```